The Voila API plugin can be used in two ways once it is installed. Users can ask Claude about any Voila API operation, for example with a prompt such as "Show me how to authenticate with the Voila API". They can also invoke the plugin's skill directly with this command:

```
/voila-api
```

The plugin is listed in the Claude plugin marketplace and documents The Despatch Company's Voila API.